**Q: Minimum config to look up an Anthropic MCP tunnel in Terraform?**

One argument. The `anthropic_beta_tunnel` data source of the Anthropic Terraform provider (`anthropics/anthropic`) requires only `tunnel_id`, a String holding the ID of the tunnel in the form `tnl_...`. An MCP tunnel lets Anthropic reach MCP servers inside a private network.

```hcl
data "anthropic_beta_tunnel" "example" {
  tunnel_id = "tnl_..."
}

output "tunnel_id" {
  value = data.anthropic_beta_tunnel.example.id
}
```

Replace `tnl_...` with your tunnel's actual ID. The read-only `id` attribute used in the output holds the tunnel's ID too, in the same `tnl_...` form. The only other argument, `betas`, is optional.